**From a user's question to Claude's answer with MCP tools**

A user's question reaches Claude together with a list of tools that the application fetched beforehand from a Model Context Protocol (MCP) server. If Claude decides to use one of them, the application's code has it executed and passes the result back, and Claude then writes its response to the user. Two steps in this sequence touch the MCP server: fetching the tool list and executing the chosen tool. Both go through the MCP client.